**Q: To avoid missing early messages, shouldn't I attach my `command-channel-message` listener right after `client.init()`, before joining the Zoom session?**

That order fails. In the Zoom Video SDK for Web, the command channel subsystem is not active until a session has been joined, so a listener registered between `client.init()` and `client.join()` will not receive messages:

```javascript
// WRONG
await client.init('en-US', 'Global', { patchJsMedia: true });
client.on('command-channel-message', handler);  // WILL NOT RECEIVE MESSAGES
await client.join(topic, jwt, userName);
```

Both the `getCommandClient()` call and the listener registration must come after `client.join()`:

```javascript
// CORRECT
await client.join(topic, jwt, userName);
const cmdClient = client.getCommandClient();
client.on('command-channel-status', (status) => { /* ... */ });
client.on('command-channel-message', (payload) => { /* ... */ });
```

The Zoom plugin's Web example marks this setup order as critical.